The head of a small marketing team has more campaign work than people and no approval to hire. She wonders whether software could take on assignments in a way she can still supervise. monday, an AI workspace powered by Claude, offers agents for this. They come in two kinds, ready-made and custom, and they join a team. Managing them follows a pattern she already uses: she would assign them work and review it as she does with any teammate. monday's Claude Marketplace listing describes this as running "an unlimited workforce for any job" and says the agents "start working right away." Those phrases are the listing's claims about scale and speed.